**I have memory turned on, so is Claude automatically writing a report about me every month in the background?**

It isn't. Even with memory enabled, Claude's monthly recap, a summary of your topics and usage patterns, is generated only when you open it. On the web and Claude Desktop, opening it means going to **Settings > Wellbeing** and selecting "View" under **Reflect**, or visiting **Settings > Reflect** in the older Settings layout. If you never open it, Claude doesn't create a recap for you. That means you can keep memory on and simply leave the Reflect page unopened if you don't want a recap made.